**Q: Writing my own colors mod for the Claude Desktop Code tab. Which files go where, and when does it load?**

For a mod named `paper`, put everything in `~/.claude/skills/paper/`:

- `.claude-plugin/plugin.json`, the manifest
- `hooks/hooks.json`, which points to your code
- `hooks/register.js`, the code that sets the colors
- `hooks/make-colors.js` and `hooks/make-colors.d.ts`, the files for `makeColors`, the function that builds a theme from a few hex colors

A mod under `~/.claude/skills/` loads when a session starts, so start a new local session in the Code tab to see the colors. This needs Claude Code v2.1.324 or later in the Code tab, and it doesn't affect Claude Code in the terminal.